**Frequently asked questions: workload authorization grants in self-hosted Claude Managed Agents**

*What problem do grants solve?*
Some MCP servers are protected by an authorization server and expect an OAuth access token. Workload authorization grants (WAG) let your self-hosted Claude Managed Agents server get such a token for each agent, so you don't supply the token yourself. Grants belong to agent identity, and they are in beta.

*What exactly is a grant?*
It is a short-lived JSON Web Token (JWT) that your server signs. The server presents it to the authorization server that protects the MCP server and trades it for an access token.

*Does the grant represent the person using the agent?*
No. The grant identifies the agent, not a user.

*Can two deployments share one issuer and signing key?*
No. The issuer and signing key must be ones that no other deployment uses.

*Will any MCP server work?*
The MCP server has to use the streamable HTTP transport. Its URL must be `https`, with no query and no `%`. A URL such as `https://mcp.example.com/tickets` meets the URL rules.

*Which authorization server do I need?*
You need one that fits grants. The open-source server Keycloak is also an option, with extra setup.

*What else must be in place first?*
Every server must run the latest release, and you need an API client that points at your server.

*How do I get self-hosted Claude Managed Agents at all?*
Contact your Anthropic account team to request access.